Turning on a Claude organization's IP allowlist enforces the list as it is stored at that time, including changes you didn't make. During a period with the allowlist off, someone holding a stolen credential can alter the list through the Admin API (beta) regardless of the address they send from. Check every range first, for example with `GET /v1/organizations/ip_allowlist`, whose response shows the off state as `enforcement` set to `{ "type": "disabled" }`.